`truegradient-forecast-lookup` is the retrieval skill in the TrueGradient Planning Analysis plugin for Claude. It looks up the final forecast, actual sales or the forecast uncertainty interval in TrueGradient data. A lookup can target a specific product, SKU, variant, category, brand, channel, customer, region or time period.